**Incident review: a translation pipeline that broke on launch day**

*Summary.* A translation service on the Claude Messages API switched its slow glossary lookup to async tools, which let a tool call keep running while the conversation continues. Such a call reports back with a running result (the work is still in progress) or a late result (one added to `messages` afterwards). The wait tool is the entry in `tools` that Claude calls to wait on running work. The team hit four problems on launch day.

*The nightly batch.* The requests in it that declared the wait tool came back `errored`. Batch processing is not available with async tools, and a batched request that contains the wait tool or `status` ends that way. The job now sends ordinary Messages requests.

*On-demand summaries.* Requests that set `compaction` returned 400 errors. The team assumed they could retry once lookups finished, but a running or late result anywhere in `messages` triggers the error even when no call is still active. Compaction on demand is unavailable with async tools.

*The advisor.* Requests using the advisor tool also returned 400. The configured advisor `model` did not support async tools, which is required whenever a request holds the wait tool, a running result or a late result.

*MCP lookups.* An attempt to make MCP connector calls async was abandoned. The connector, server tools and programmatic tool calling may appear in the request, with limits, but their calls can't be async.

*Follow-up.* The SDK tool runner is the third unavailable feature, so the service keeps a loop of its own that calls the Messages API directly. Message threads and server-side fallback are supported only with limits, and both need review before adoption.